Your workspace ID in Claude Models on Google Cloud (Anthropic managed), the Claude API run by Anthropic and reached through a Google Cloud project, is found in the Claude Console. The last step of account setup is the time to look it up and copy it, since you are already in the Claude Console at that point. Every caller of the offering needs this ID, so pass it on to your developers.